Before Claude can do shared work for a Slack channel inside another tool, it has to have an identity in that tool. Most often this is an email address the tool can send an invitation to, and a service account fills the role in some tools that don't support email accounts. This dedicated account is a requirement of Claude Tag (Team and Enterprise plans). While it is missing, an individual member's requests can still be served through that member's personal claude.ai connector to the tool, provided they allow it.